The full invocation of the Claude API skill's latency command is a single line:

```
/claude-api latency-optimize
```

Two facts locate this command. Its home is the Claude API skill, and the environment where a developer runs it is Claude Code. Once run there, it measures where an application waits for the Claude API and tests changes that shorten the wait without lowering output quality.